**Runbook: validating an Idira SWA token file on a VM**

Use this procedure when a workload on a virtual machine or bare-metal host calls the Claude API through Workload Identity Federation, and spiffe-helper keeps its JWT-SVID (the short-lived identity token from Idira Secure Workload Access, SWA) in a file.

1. Work on the host where the workload runs, as the workload's user. The Kubernetes equivalent is `kubectl exec` in the application container.
2. Keep the token local. A JWT-SVID is a live credential, so a web-based decoder is off limits.
3. Decode the file:

```bash
jq -rR 'split(".")[1] | gsub("-";"+") | gsub("_";"/") | @base64d | fromjson
 | {iss, sub, aud, lifetime: (.exp - .iat)}' "$ANTHROPIC_IDENTITY_TOKEN_FILE"
```

4. Check the four output fields:
   - `iss` equals the issuer URL that you registered.
   - `sub` equals the SPIFFE ID that your federation rule matches.
   - `aud` contains `https://api.anthropic.com`.
   - `lifetime`, which is `exp` minus `iat`, is `3600` or less, unless you raised the issuer's maximum.
5. Correct whatever differs:
   - **Audience:** request the JWT-SVID with the Anthropic audience.
   - **Issuer:** this is the `jwt_issuer_mismatch` failure. Provided that `iss` is your SWA trust domain's issuer URL, copy it character for character into the federation issuer's `issuer_url`, keeping any trailing slash.
   - **Lifetime:** this is the `jwt_lifetime_too_long` failure. Reduce the trust domain's `jwt.token_ttl`, or increase the issuer's maximum lifetime in the Claude Console.